**Q: Invezgo for Claude: end-of-day prices only?**

No, it reaches further than closing prices. For Indonesian stocks, the Invezgo connector's Claude marketplace listing names price charts in both real-time and historical form, along with intraday data, meaning data from within the trading day. Three more items appear in the same group: the order book, the order queue and running trade. With Invezgo connected, you could ask Claude for a historical chart of a stock on the Indonesia Stock Exchange (IDX) and then ask to see that same stock's order book or its running trade.